When a developer returns an earlier thinking block to the Claude API and the block fails the prefix check, the request is rejected with HTTP 400 and the error type `invalid_request_error`. Diagnosis is a comparison between two requests, the one that generated the block and the one that failed. Differences in the `system` prompt, the `tools`, or the messages preceding the block are what to look for. This failure is known as the "thinking block bound to a different conversation" error.